**`register(on)` in a Claude Code mod**

`register(on)` is the function that a Claude Code mod's JavaScript code file exports. A mod is a plugin with hook code, and inside `register` each call to `on` attaches a hook to an event. The event name comes first and the handler last. An optional filter can be passed as the second argument to limit when the hook runs.

```javascript
export function register(on) {
  on('session.start', async ($, e, next) => {
    return next(e)
  })

  on('command.run', { command: 'hello-tabs' }, async ($) => {
    return {}
  })
}
```